**Q: I added my own domain to my Zoom App's allowlist. That's the only entry it needs, isn't it?**

Only if the frontend loads nothing from other domains and calls no other API domains directly. The Zoom client loads URLs solely from allowlisted domains, and the Zoom plugin's Zoom Apps architecture guide lists four kinds of required entries:

- The app's own domain, for example `yourdomain.com`.
- `appssdk.zoom.us`, if the CDN is used.
- Any CDN domains serving fonts, CSS or images.
- Any API domains that the frontend calls directly.

A Zoom App that loads a font from an outside CDN, for instance, needs that CDN's domain on the list beside its own domain. Entries are added in Marketplace -> Your App -> Feature -> Zoom App -> Add Allow List.